**Where does `disable_parallel_tool_use` belong for computer use?**

*Our remote machine accepts one command, replies, then waits. A colleague mentioned this flag, and I was about to add it to the computer toolset entry.*

Put it in `tool_choice` instead, with the value `true`. It isn't one of the parameters of the `computer_toolset_20260801` entry, which accepts `type`, `configs`, `cache_control` and `allowed_callers`.

The flag suits your setup. With the computer use toolset on the Claude API, a turn often contains several calls at once, known as a batch action. Once `disable_parallel_tool_use` is `true` in `tool_choice`, each turn holds at most one member `tool_use` block, such as a single `left_click` or `screenshot`. That matches an agent loop that can run only one action per round trip.